**Q: Our agent writes perfectly fine SQL, but it keeps missing what people are really after when they ask something. Has Anthropic dealt with that?**

Yes, by supplying business context. In its June 2026 article on self-service analytics with Claude, Anthropic's data team calls this the layer most teams skip and the one it underrated the longest. An agent that doesn't understand the business answers what the user asked but not what they meant. It won't know, for example, that "the Q2 launch" refers to a specific product or that two teams define the same term differently. Anthropic pipes in a company knowledge graph of indexed docs, roadmaps, decision logs and its organizational structure, so the agent can resolve ambient references and ask better clarifying questions.